Local items left idle for 30 days, or for the cleanup period an organization has set, can be permanently removed from members' computers, beginning within minutes of the next time the app opens. The affected items are Claude Code transcripts and prompt history, Cowork (local mode) tasks, and sessions in Claude Desktop's Code tab. For this reason, a Claude Enterprise organization on the chat-only HIPAA configuration should ask members to make backups before it applies the unified HIPAA configuration.